**Choosing Between Server-Side and SDK-Based Compaction**

Context compaction shrinks an agent's conversation history so that a long task can keep running. The Claude Cookbook's compaction recipe, published on November 24, 2025, names two ways to get it and says when each one fits.

**The two options**

Server-side compaction handles context management automatically, with no SDK-level configuration.

SDK-based compaction comes from the `compaction_control` parameter in the Anthropic Python SDK. It compresses the history when token usage goes over a threshold that you can configure, which lets a task run past the typical 200k token context limit. It targets tool-using agents whose conversations become very large over many iterations.

**Which to pick**

| Situation | Choice |
|---|---|
| The agent runs on Opus 4.6 | Server-side compaction is recommended, since nothing has to be configured in the SDK |
| The agent runs on an older model | SDK-based compaction with `compaction_control` is useful |
| A different, cheaper model should write the summaries | SDK-based compaction with `compaction_control` is useful |

A team on Opus 4.6 with no preference about who summarizes can take the server-side route. A team that wants to hand summarization to a less expensive model has a reason to use the SDK route.

**Before taking the SDK route**

The recipe for SDK-based compaction lists three required tools: Python 3.11 or newer, an Anthropic API key, and version 0.74.1 or later of the Anthropic SDK. It also expects that you already know the basics of tool calling and agentic patterns.